A junior sell-side analyst has a spreadsheet to build for a company her team is about to start covering, and she wants to know which part needs the most care. Anthropic's financial-services GitHub repository gives an answer in the initiating-coverage skill, part of its equity-research plugin. Task 2 of that skill, Financial Modeling, extracts historical financials and builds an Excel model with projections and scenarios. Its workflow flags Step 2, Model Revenue, with this line: "CRITICAL: This is the most important and detailed part of the model."

The detail is in the row counts: 20-30 rows for revenue by product or category and 15-20 rows for revenue by geography. Later parts also depend on revenue. Cost of revenue and R&D are each shown as a percentage of it, and the income statement links to the Revenue Model tab.